While trying out a new Terraform module, a contractor wants to look at only a handful of a role's permissions to see their shape, not the full list. The `anthropic_beta_rbac_role_permissions` data source in the Anthropic Terraform provider (`anthropics/anthropic`, public beta) takes an optional argument for that, `max_items`. It is a Number that sets the maximum number of items to fetch.

```hcl
variable "rbac_role_id" {
  type = string
}

data "anthropic_beta_rbac_role_permissions" "sample" {
  rbac_role_id = var.rbac_role_id
  max_items    = 5
}
```

When `max_items` is unset or set to 0, all items are fetched. A value of 0 therefore does not mean "fetch nothing". Once the contractor needs the role's complete permission list, he can delete the line or set it to 0.